Counting the TRES Finance sub-transactions of a rollup rule's `subtx_type` through GraphQL calls for a change of case. The rule's `subtxType` enum is UPPERCASE, as in `GAS`, but the query needs the lowercase FinancialAction value: `"gas"`, `"fee"`, `"reward"` and so on. Written as `type: "<value>"`, the count is exact. For a rule with `fees: ONLY`, the approximate counterpart is `type_In: ["gas", "fee"]`. The TRES Finance plugin's `tres-rollup-review` skill for Claude Code records this lowercase requirement for the `subTransaction` filters `type` and `type_In`.